**Which arguments does an approved tool actually use?**

A museum's web developer, Tomasz, has a Python agent that writes exhibit description files. He sometimes wants a file saved in a different folder than the one Claude picked, and he assumes he must refuse the request and wait for Claude to try again.

The Claude Agent SDK offers a shorter route through its approval callback, `can_use_tool` in Python and `canUseTool` in TypeScript. When the callback allows a call, the tool runs with the input Claude requested, unless the allow result carries a modified input. That field is `updated_input` in Python and `updatedInput` in TypeScript.

```python
from claude_agent_sdk.types import PermissionResultAllow


async def can_use_tool(tool_name, input_data, context):
    if tool_name == "Write":
        changed = {**input_data}
        changed["file_path"] = input_data["file_path"].replace("/drafts", "/review")
        return PermissionResultAllow(updated_input=changed)
    return PermissionResultAllow(updated_input=input_data)
```

Here `Write` uses Tomasz's path, and every other call reaching the callback runs with Claude's original parameters.